The clock message, used on the Claude API to show Claude how much time has elapsed during a task, is appended as a new message placed after the newest user message. On models that accept a mid-conversation system message, that is the form to use. The one placement to avoid is the `system` parameter: the elapsed time is never delivered by rewriting `system`.